`CitationsConfigParam` turns on citations, the references from Claude's response text back to a supplied document, in the Anthropic C# SDK. It is assigned to the `Citations` property of a `DocumentBlockParam` with `Enabled = true`. The setting is made per document, so it is written on the document block itself within the user message's content list.

```csharp
new DocumentBlockParam
{
    Source = new PlainTextSource("The grass is green. The sky is blue."),
    Citations = new CitationsConfigParam { Enabled = true },
}
```